GoVola is a flight-search plugin listed in the Claude marketplace on claude.com, where it can be added to Claude. Its listing describes it as a way to search for flight offers by comparing routes and prices across airlines. The listing also says GoVola surfaces alternatives, including multi-airline combos, so that a traveler can pick the option that best fits their time and budget.